**Q: I'm new to the Zoom plugin for Claude. Does it have anything on getting a Mac app into a meeting?**

Yes. The Zoom plugin, which lives under `partner-built/zoom-plugin` in Anthropic's knowledge-work-plugins GitHub repository, has a Meeting SDK skill that includes an example called "macOS Join/Start Pattern". Its path inside the plugin is `skills/meeting-sdk/macos/examples/join-start-pattern.md`.

The example lays out two flows for a macOS app built on the Zoom Meeting SDK. One is joining a meeting as an attendee, and the other is starting a meeting as the host. After those two flows it lists a short set of guardrails: keep the SDK secret off the client, validate delegate callbacks under both default and custom UI, and handle leave and end transitions for cleanup.